**Worked example: planning a new Claude Code plugin**

Suppose a developer wants to build a plugin, an extension for Anthropic's coding tool Claude Code. The plugin will offer a slash command and an event handler, and the developer hopes to contribute it. The plugins README in the anthropics/claude-code GitHub repository settles several decisions.

**Which files describe the plugin?** In a folder called `plugin-name/`, the developer puts metadata in `plugin-name/.claude-plugin/plugin.json` and writes documentation in `plugin-name/README.md`, at the plugin root.

**Which optional parts are needed?** The slash command goes in `plugin-name/commands/`, and the event handler goes in `plugin-name/hooks/`. The standard structure offers three more optional parts at the root: `agents/` for specialized agents, `skills/` for Agent Skills and `.mcp.json` for external tool configuration. This plugin has none of those features, so the developer leaves all three out.

**How does Claude Code get set up for using plugins?** The plugins README lists the sequence as installing Claude Code globally, navigating to the project and running `claude`, and then installing or configuring plugins. Its install step is this command:

```bash
npm install -g @anthropic-ai/claude-code
```

The repository's main README labels the npm method as deprecated and lists other installers. This developer picks Homebrew, which the main README offers for MacOS and Linux:

```bash
brew install --cask claude-code
```

**Where does the contribution go?** Although the structure is documented in anthropics/claude-code, the plugin does not belong in that repository. Anthropic's plugins are developed in anthropics/claude-plugins-official, and the README directs new plugins there, so the developer contributes to claude-plugins-official.